**A `restrict` guest policy that nobody configured**

Seeing `guest_policy` as `{ "type": "restrict" }` on a Slack channel doesn't prove that an admin chose it. In one example read with inherited values through the Claude Tag API (beta, Claude Enterprise only), that policy is the built-in value, shown alongside `null` for both `reply_mode` and `environment_id`. None of the three was set by the channel, the workspace or the organization-wide Slack defaults. Their entries in `sources` say so by reading `{ "type": "default" }`.